Hitting the turn limit in a single-shot `query()` call ends the run with an error result, and the Python Agent SDK surfaces that as an exception. The same happens for other error results from a single-shot `query()`. The type to catch is `ResultError`, available from Python Agent SDK 0.2.140 onward.

```python
try:
    async for message in query(prompt="Create a Python web server", options=options):
        print(message)
except ResultError as error:
    print(error.subtype, error.terminal_reason)
```

Here `options` is a `ClaudeAgentOptions` object.